A production planner is handed a draft quote and needs to know which step is which, and where on the floor each one is expected to run. On the internal cost sheet produced by the quote-build skill, part of the Claude for Manufacturing plugin, the first two columns of each operation's row answer her.

The Op column holds the `op_seq`, the operation's sequence identifier, together with its description. The Work center / cell column comes from one of two places: the routing, or the machine class map. Machine classes are kept in the `Machine classes` table under `### Machining data` in the `## Plant context` block, whose columns are Machine class, Work centers, Cell, Setup hours, Tool change min and Basis.